**My linked billing calls fail with a 403 saying the profile isn't billable. Should I just have the customer link again?**

Find the cause first. In linked billing on the Claude API (part of Claude Platform OAuth, in beta), where your OAuth app bills requests to a customer's Claude organization, `403 user_profile_not_billable` has four causes. Check them in this order:

1. The credential that your request used.
2. Operator-only authentication is turned off, so your service account alone can't bill the customer.
3. The customer's organization is ineligible or has no billing set up.
4. Something that only Anthropic can see.

Relinking the same organization can fix only the second one. For the other three, the customer would repeat the approval flow and you would still get the error.